The Admin API now returns Claude Academy enrollments, as Anthropic announced in the Claude changelog. Through it, eligible Claude Enterprise organizations can read three things about their current members: their Claude Academy enrollments, the status of those enrollments, and completion dates. The data is limited to courses that count toward the organization, and it covers people who are currently members.